An admin who wants Claude Tag sessions to reach any host, rather than naming domains one at a time, can do so with a single domain entry. The reach is limited to the ports listed in that entry, and no credential is attached on its account. Cloud metadata endpoints and private or internal network addresses stay unreachable from an Anthropic-hosted sandbox regardless. The entry is the `*` domain, and the configuration is called allow-all egress.